The Evernote plugin is listed in the Claude marketplace at claude.com/marketplace/plugins/evernote. It connects Evernote to Claude, and its listing describes what a user can then do: search notes, edit and organize them, create new ones, and bring their knowledge into every conversation. The page has an "Add to Claude" link. The plugin works through the Evernote MCP server, the component that links an Evernote account to AI tools.